**Q: Our summary of a `/claude-api hillclimb` run bolds every number that changed between rounds, and reviewers say it's unreadable. How should it be laid out?**

Use one row per round, and highlight far less. Each row of the final report's table holds the round, a one-line description of the change made to the Claude app, the train score (cases read while iterating), the test score (held-out cases), and the guardrail columns, each with its ratio to baseline.

For emphasis, flag a delta only when it clears noise. Deltas that don't clear it are suppressed or greyed out, which leaves the reviewer's eye on the rounds where something actually moved. Bolding every change gives random fluctuation the same weight as a real effect.